**Q: I'm an Owner on our Claude Team plan, though I've never touched the Claude Console. Am I able to claim our included API credits?**

You meet one of two requirements. On the plan side, a Team plan's credits can be claimed by the Primary Owner or an Owner, which includes you. On Max or Ultra, it has to be the subscriber. The second requirement is on the Console side: you also need the Admin or Billing role in the Claude Console organization being linked.

If your company already has a Console organization, get one of those two roles in it before claiming. If it has none, create one at platform.claude.com first, or create it during the claim flow.